**An approved-server list that the desktop app seems to ignore**

Mei-Lin rolled out a list of approved MCP servers and a `managed-mcp.json` file for her engineering department. A designer then showed her a Claude Code session in the Claude desktop app that was using a claude.ai integration missing from both.

That result is expected. The integration is a claude.ai connector, an MCP server connected through claude.ai, and the desktop app delivers connectors to its local and SSH sessions in-process. In those sessions, neither the MCP allowlist nor `managed-mcp.json` filters connectors.

A denylist can do the job. On Claude Desktop v19.9903.0 or later, a denylist entry in managed settings can block a connector in local and SSH sessions. Mei-Lin should confirm that the designer's app is at that version or newer, then add the connector to `deniedMcpServers` in managed settings.